Three partner claims about financial work appear in Anthropic's announcement of new Claude for Small Business integrations. Coding and matching transactions as they arrive, and catching anything outside policy, is attributed to Expensify. A real-time source of truth on the business's numbers, available inside the conversation, is the claim made for Xero. Delegating day-to-day tasks like cash flow monitoring and invoice follow-up, with the owner still controlling every decision, is what the statement about Stripe describes.